**Q: I've implemented a few RPC protocols and would have made the task ID an ordinary parameter. Why did MCP's SEP-1686 put it somewhere else?**

SEP-1686 (Tasks, created 2025-10-20) placed task information in `_meta`, the metadata field of a message, rather than in dedicated request parameters, to keep a clear separation of concerns. Request parameters say "what to execute": they define the operation. Task metadata says "how to track execution." The proposal groups it with other concerns that are orthogonal to the operation, such as progress tracking and task management, and argues that this boundary makes the protocol easier for implementers to reason about.

The rationale belongs to the experimental tasks feature shipped in the `2025-11-25` Model Context Protocol specification. SEP-1686 is preserved as a historical record, so the current specification is where authoritative requirements are found.